**Q: Our sales team lives in the CRM all day and keeps asking for calling built in. What kinds of CRM setups does the Zoom plugin's phone skill actually describe?**

Several of the high-level scenarios in `build-zoom-phone-integration`, the Zoom Phone skill in the partner-built Zoom plugin in Anthropic's knowledge-work-plugins repository, fit that request. One is a CRM softphone pane that uses Smart Embed, Zoom Phone's iframe-plus-postMessage surface, together with contact search/match callbacks. Another is click-to-call from an account or contact table via `zp-make-call`. A third is a call disposition workflow that uses `zp-save-log-event` and a custom notes page. The skill gives details in `scenarios/high-level-scenarios.md` and cites Zoom's CRM sample at https://github.com/zoom/CRM-Sample as a reference.